Three teams at a game studio added Claude to their own Slack workspaces months ago. Now Ikram, the studio's Slack Org Owner on Enterprise Grid, is rolling it out company-wide and plans to remove those three installations first for a clean start.

That cleanup would destroy data. Uninstalling the Claude app from a workspace deletes that workspace's Claude data. When setting up Claude Tag (the product that runs `@Claude` in Slack) across an Enterprise Grid, workspaces that already installed the app on their own keep their installations in place. Ikram should skip the uninstall, sign in to one of the Grid's workspaces, open the Claude for Slack listing at https://claude.com/claude-for-slack, and choose **Add to Slack > Install to entire organization** anyway.